A `uprof_` ID identifies one user profile on Claude Platform, and Anthropic is the party that assigns it. The value is opaque: none of the details you provided about the end customer, such as a name or metadata, are held in it. You create the profile a single time for each end customer, meaning a person or company that uses Claude through your product. From then on, every Claude API request you make for that customer carries the ID, which attributes the request to them.